Given a JPEG on disk, a Python developer who wants its token estimate for Claude first turns the bytes into a base64 string, then wraps the string in a content block beside the accompanying text:

```python
import base64

with open("/path/to/photo.jpg", "rb") as image_file:
    image_data = base64.standard_b64encode(image_file.read()).decode("utf-8")

image_block = {
    "type": "image",
    "source": {"type": "base64", "media_type": "image/jpeg", "data": image_data},
}

client = anthropic.Anthropic()
response = client.messages.count_tokens(
    model="claude-opus-5-6",
    messages=[
        {
            "role": "user",
            "content": [image_block, {"type": "text", "text": "What is in this photo?"}],
        }
    ],
)
print(response.json())
```

Encoding is required, since `url` and `file` sources cannot be counted. The SDK method that returns the `input_tokens` total is `client.messages.count_tokens`.